Copying a removal command unchanged is right only when your Claude Enterprise MCP tunnel install matches what the command expects. On Docker Compose, that means running it inside the install's deployment directory. On Helm, it means the file `values.yaml` and the standard name. Take an install called `tunnel-b`: its pod listing becomes `kubectl -n tunnel-b get pods`, because a different install name replaces `mcp-tunnel` throughout its steps and commands.